A fintech startup's operations lead maintains six nearly identical access setups, one per department. Whenever a common feature changes, she edits all six.

Custom roles on the Claude Enterprise plan are designed for layering instead. Permissions are additive, meaning that a member gets everything granted by any of their roles. A base role can therefore cover common features, while additional roles add specific capabilities and admin permissions.

She creates a "Standard Access" role with web search and memory and assigns it to an "All Users" group. She then creates a "Developer" role with Cowork and Claude Code and assigns it to an "Engineering" group. An engineer in both groups gets all four: web search, memory, Cowork, and Claude Code. A later change to shared features touches only the base role. That base should hold only what everyone may have, since another role can't remove a permission it grants.